# Design note: retiring the Claude Code advisor across an organization

**Context.** One group of our developers runs Claude Code on Claude Platform on AWS. Another group uses cloud sessions in a shared environment on a Claude subscription. Both use the advisor, the second model that Claude consults at key moments. It is a server tool that runs on Anthropic's infrastructure and is open to subscription and API-billed accounts alike. It is also deprecated, and its behavior, pricing, and availability may change.

**Decision.** We will follow Anthropic's recommendation and have developers choose a single strong model with `/model`. Claude Code has been optimized to run without the advisor.

**Claude Platform on AWS group.** The advisor turns off there on January 20, 2027 UTC, for installations at Claude Code v2.1.353 or later. The same date and version condition apply to Claude Models on Google Cloud (Anthropic managed). Developers on an earlier version must turn the advisor off themselves to stop using it, so the rollout checklist records each developer's version.

**Cloud session group.** A project that still needs the advisor after the January 2027 turn-off can request an exception. The variable `CLAUDE_CODE_ENABLE_DEPRECATED_ADVISOR`, set to `1`, goes into the cloud environment's variables, and the developer then starts a new session. It requires Claude Code v2.1.353 or later. Because this group's environment is shared, the request goes to an Owner of the organization, who adds the variable.